A genealogy site's research helper has working back-end code, yet the definitions it sends to the Claude API read like a rough draft: eighteen functions, labels such as `records` and `find`, and two-word explanations. The developer wants to know what to revise without touching the code that runs the searches.

Three of Anthropic's tips for effective tool use concern exactly this layer, the way tools (callable functions with a name, description and input schema) are presented to Claude:

1. **Detailed descriptions.** Claude relies heavily on them to understand when and how to use a tool, so "Census search" becomes a few sentences that include when to call it.
2. **Specific names.** Just as `get_current_weather` is better than `weather`, `search_census_records` says more than `records`.
3. **A limited count.** Too many tools can confuse the model, so the eighteen get trimmed to the focused set that family research needs.